**Troubleshooting: a Claude Managed Agents agent loses access to an MCP server after working for a while**

*Symptom.* MCP tool calls authenticated with an `mcp_oauth` vault credential succeed at first, and later the agent no longer has access.

*Likely cause.* The credential was stored without a `refresh` block. Leaving `refresh` out is the correct form when you hold only an access token with no refresh capability, but such a credential works only until the token expires. Auto-refresh exists only when the block is present.

*Fix.* Get a refresh token if the server offers one. Each MCP server defines its own way of issuing the initial access and refresh tokens, so consult its documentation. Then store a credential whose `auth` object includes the block:

```json
"refresh": {
  "refresh_token": "<refresh token>",
  "client_id": "<your OAuth client_id>",
  "token_endpoint": "https://api.notion.com/v1/oauth/token",
  "token_endpoint_auth": { "type": "none" }
}
```

Anthropic posts the `refresh_token` grant to `token_endpoint` and keeps the token fresh from there.

*Check the client type.* The `token_endpoint_auth` field is a discriminated union, so its `type` decides which other fields it carries. Match it to your OAuth client:

- A public client with no secret uses `{type: "none"}`.
- A confidential client that sends its secret through HTTP Basic auth uses `{type: "client_secret_basic", client_secret: "..."}`.
- A confidential client that sends its secret in the request body uses `{type: "client_secret_post", client_secret: "..."}`.

*Check the session.* Credentials are added with the beta method `client.beta.vaults.credentials.create(...)` to a vault made by `client.beta.vaults.create(...)`. The session must reference that vault at creation through `vault_ids: ["vlt_..."]`.